**I'm seeing `client_asserted` and `synthetic_marker` in a local session transcript from the Claude Compliance API. Does that mean somebody modified the client?**

Not necessarily. Both `provenance` types can result from normal request or client processing, not only from client modification.

`client_asserted` marks assistant content that the client supplied as conversation history, rather than content Claude produced during this session. The message's `content` shows what the model received, but its authorship is not verified. This type never appears on user-role messages.

`synthetic_marker` marks a transcript marker that the local session messages endpoint generated itself, rather than content that either party sent during the session.